**Planning a migration to a Claude model where thinking can't be turned off. Our current workload runs without thinking. What should I budget for?**

Allow for a larger output bill. A workload that previously ran without thinking can bill more output tokens after moving to a Claude model where thinking is always on.

On such a model, the effort parameter (`output_config.effort` in the Claude API) is the main control over thinking spend. Plan to compare effort levels on your evaluation set, because lower effort trades capability for cost. Carrying over an old `thinking` setting is risky, since some current models reject a disabled or budgeted `thinking` configuration with a 400 error. A low `max_tokens` is no substitute, because it cuts responses off mid-thought.